`session.outcome_evaluation_ended` and `session.updated` are Claude Managed Agents webhook types that report on a session apart from its run status. `session.outcome_evaluation_ended` fires when the outcome grader finishes one iteration, so it marks a single grading pass. `session.updated` fires when the session's properties change, such as its name or configuration. Both use the usual thin payload of event type and resource IDs. Webhook names form their own namespace, and the similar SSE event `span.outcome_evaluation_end` should not be used in a webhook handler.